A language school generates lesson plans with Claude and is about to give it a tool that starts parallel agents. The developer wants full-course overhauls to use it, but a request for five practice sentences should stay cheap.

The `Workflow` tool in Anthropic's orchestration mode example for the Claude API (written in Python for `claude-opus-5-6`) puts an opt-in rule into its own description:

```python
"Opt-in: only use this tool when the user explicitly asks for a workflow, or when a "
"system message confirms that orchestration mode is on.\n\n"
```

Two triggers permit the tool. A teacher can ask for a workflow outright, or the application can announce orchestration mode, a session-level switch for default fan-out, in a mid-conversation system message. Those messages are supported on particular models and platforms, so the developer should check support first. The mode isn't an API parameter. The rule matters because a single fanned-out request can spawn many subagent conversations and multiply token usage.